**I disabled thinking on Claude Opus 5 to save money, and now the output is occasionally odd. Isn't turning it off the cheapest sensible option?**

Usually there is a better trade. With thinking disabled, Claude Opus 5 can occasionally show two artifacts in its visible output: tool calls written as plain text, and leaked internal XML tags. The primary fix for both is to leave thinking enabled and manage token cost through effort, the parameter that controls how much the model thinks.

Lowering effort also tends to win on quality. For most tasks, Claude Opus 5 with thinking enabled at `low` effort outperforms the same model with thinking disabled, at a similar cost. Try turning thinking back on and stepping effort down.